The Ambiguous plugin for Claude lists admin tools, each named with the prefix `admin_`, on its Claude marketplace page. Ambiguous is a workspace of 17 productivity apps for human-AI collaboration. The eight admin tools shown here fall into three areas: four for integrations, three for invites and one for mail suppression.

```
admin_integrations_list
admin_integration_update
admin_integration_delete
admin_integrations_slack_channels
admin_invites_list
admin_invite_resend
admin_invite_delete
admin_mail_suppression_create
```